**I'm new to Zoom Apps and opened my page in an ordinary browser. `window.zoomSdk` is defined, so I assume the SDK should work outside Zoom as well?**

It won't. The zoom-apps-sdk skill in the partner-built Zoom plugin (from Anthropic's knowledge-work-plugins repository) states that the Zoom Apps SDK functions only inside the Zoom client. In a regular browser the `window.zoomSdk` object is present, but calling `sdk.config()` throws an error. The skill's advice has two parts: always wrap the call in try/catch and show a fallback UI, and add a 3-second timeout in case the SDK hangs. In the code below, `showDemoMode()` is your own function that renders the fallback screen.

```javascript
let sdk = window.zoomSdk;

async function init() {
  try {
    await sdk.config({
      capabilities: ['shareApp', 'getMeetingContext', 'getUserContext'],
      version: '0.16'
    });
  } catch (error) {
    showDemoMode();
  }
}

document.addEventListener('DOMContentLoaded', () => {
  init();
  setTimeout(() => { if (!sdk) showDemoMode(); }, 3000);
});
```